An infrastructure lead provisions a development box per engineer under one domain, all reached through a gateway server. She wants Claude Desktop to run remote work only there, without listing every box by name.

The `sshHostAllowlist` key in Claude Code's managed settings takes hostname patterns and limits Desktop's SSH sessions to matching hosts, for users who sign in with a Claude account:

```json
{
  "sshHostAllowlist": ["*.devboxes.example.com", "bastion.example.com"]
}
```

This allows `devboxes.example.com`, its subdomains, and the host `bastion.example.com`. Desktop refuses to connect if the `hostname` that `ssh -G` prints for a host matches no pattern, so she writes patterns against that value. The jump hosts that Desktop checks on the way to a destination must match a pattern too, which is why her gateway is listed. Users can also start sessions on it once it is listed.